Setup finished weeks ago at a paint manufacturer, and Claude had been answering from the color-formula server without trouble. Now the running deployment logs `certificate signed by unknown authority`. The site sends its outbound traffic through a forward proxy.

For MCP tunnels in Claude Enterprise, this message in the tunnel client's log is handled through the forward proxy setup. Begin at the step **Choose what the forward proxy inspects** and work onward. On reaching **Continue the deployment**, pick the case for a running stack.

Note which log the line came from, because the same text can appear when the setup component fails and logs `init failed`. The starting step is the same there, but **Continue the deployment** uses the case for a failed setup. The paint manufacturer's line is in the tunnel client's log, so the running-stack case applies.